Yusuke Kaji, General Manager of AI for Business at Rakuten, found that running an agent unattended on a multi-hour task was a gamble before Claude Fable 5. One early wrong assumption could burn an entire five-hour or full-day run unless a person checked in. Anthropic's July 2026 article on Rakuten identified the failure mode as a lack of self-verification: earlier models did not check their own work as they went, so a wrong turn went unnoticed and compounded.